**Q: I'm thinking of moving to a Claude plan that doesn't include widgets. What happens to the one on my Home Screen, and to its scheduled task?**

Claude-made iOS widgets are in beta on Pro, Max, and Ultra. After you change to a plan without them, the widget says "This widget isn't available for this account" the next time you open the Claude app.

If the widget gets content from a scheduled task, the outcome depends on the new plan. On a plan with no scheduled tasks, the task is saved but won't run. On a plan that does have scheduled tasks, delete the widget's task yourself under Scheduled.